How do you check an AI assistant that takes many steps on its own, without a person grading every run? A QA engineer facing that question can look at how Matillion tested Maia, its Claude-powered data pipeline assistant. According to Anthropic's case study, Matillion built a testing framework that used three large language models (LLMs) in concert. One ran Maia, a second played the role of tester, and a third acted as judge to verify outcomes. The framework let Matillion measure performance tangibly across scenario sets by tracking three things: time taken, tool selection accuracy and token consumption. The QA engineer could adopt the same division of roles and record those three measures for each set of scenarios.